Some Claude Managed Agents are needed only once, so keeping them as repository files synced by `ant apply` is unnecessary. For such one-off provisioning, Anthropic's `ant` CLI accepts the request body as YAML on standard input and creates the agent directly. The trade-off is bookkeeping: recording the agent's ID becomes the developer's job, and an agent made this way cannot be adopted by `ant apply` later. Creation uses `ant beta:agents create <<'YAML'`, and a change afterwards uses `ant beta:agents update --agent-id ... --version N`. The `beta:` prefix sets the right `anthropic-beta` header automatically.